**New to this. I'm writing a parser for Anthropic's cost report endpoint, so what does the outermost JSON look like when the call succeeds?**

An HTTP 200 from `GET /v1/organizations/cost_report`, the legacy Get Cost Report endpoint of the Claude API, is a JSON object with three top-level fields:

- `data` is an array of time buckets, oldest first, each holding that period's costs.
- `has_more` is a boolean that says whether further results exist.
- `next_page` is a pagination cursor, a string when more results remain and `null` when `has_more` is false.

Your parser should loop over `data` for the costs and check the other two fields to decide whether to request another page. If the integration is new, note that the recommended replacement is `GET /v1/organizations/analytics/cost` in the Usage and Cost Analytics API.